**VistaPrint on the Claude marketplace: what business needs does it say it handles?**

Three, according to VistaPrint's own description in its Claude marketplace listing. The first is getting ready for an event, where VistaPrint says it can help with signage and displays. The second is creating gifts and giveaways, meant for both a company's employees and its customers. The third is outfitting a team in custom apparel, and the listing gives branded t-shirts, polos, sweatshirts and jackets as examples. VistaPrint offers these uses to businesses in Food & Beverage, Health, Wellness and Beauty, Retail, or any other field.